A crossword publisher's agent was checking clues for a puzzle book when it paused at its $5 spending limit. The editor wants the work finished but still wants a ceiling, and the developer's first idea is to remove the limit now and restore it tomorrow.

That plan fails in Claude Managed Agents (beta). A session created with a budget accepts two budget updates. Removing the budget with `"budget": null` is one-way, so it can't be added back. Replacing the cap with a new `max_list_cost` keeps the session budgeted, which is what the editor needs.

The amount is in cents: "500" is $5. The new cap must be strictly greater than the session's consumed list cost. If $5 has been consumed, "500" is too low, while "900" gives $4 of room. The paused work resumes automatically after the update.